Standard and Premium are the two seat types used by older, seat-based versions of the Claude Enterprise plan. Each of these seats carries a per-seat usage limit. Some Enterprise organizations are still on this arrangement instead of the current usage-based billing model, in which a seat fee pays for access and consumption is charged separately at API rates. The Standard and Premium model is temporary for those organizations, since it cannot be kept beyond their next contract renewal.